`group.slack_channel_id` identifies the Slack channel that a row's usage originated from in the Claude API's Get Cost By Dimension response (`GET /v1/organizations/analytics/cost`, in beta). It is populated only when `slack_channel_id` is in `group_by[]`. Three kinds of usage leave it null: usage outside Slack, some Claude Tag (Claude in Slack) usage that has no channel recorded, and usage recorded before channel attribution was enabled.